**Comparing the workflow tools in the WeWeb plugin**

The WeWeb plugin in the Claude marketplace, which is for building WeWeb projects using Claude, lists eight tools whose names end in "Workflow". A tool here is a named action that the plugin offers to Claude. The eight divide evenly according to whether the word "Backend" appears in the name.

| Backend workflow tools | Other workflow tools |
|---|---|
| `createApiBackendWorkflow` | `createAppWorkflow` |
| `createEventTriggerBackendWorkflow` | `createPageWorkflow` |
| `createInternalBackendWorkflow` | `createElementWorkflow` |
| `createMiddlewareBackendWorkflow` | `createFunctionWorkflow` |

In the left column, the four backend tools are told apart by the words Api, EventTrigger, Internal and Middleware. In the right column, the distinguishing words are App, Page, Element and Function. All eight names start with "create".

Neither column includes `createEnvVariable`, which the plugin lists for creating environment variables rather than workflows.

The tools for tables and data follow a different naming pattern, because they are split between two verbs. Three begin with "add" and carry WeWeb's name: `addRowToWeWebTable`, `addWeWebTableColumn` and `addWeWebTableConstraint`, for rows, columns and constraints. Three begin with "create" and omit that name: `createTableView`, `createTableIntegration` and `createTableViewIntegration`. The word "Integration" appears in two of them, once paired with a table and once with a table view, whereas none of the eight workflow tools has it.